Data outside the governed layer hasn't been validated, which is why Anthropic's data team considers it right for its Slack analytics agent to say that a question needs out-of-bounds data instead of guessing. Raw event streams, staging schemas and personal sandboxes fall outside the boundary. Inside it are the semantic layer's output tables and the curated marts feeding them. The team described this limit in August 2026 as scoping to governed data only, and applied it to the service account that Claude Tag uses to query the warehouse.